The Claude API errors page, at https://platform.claude.com/docs/en/api/errors, explains three things that the API returns when a call fails: the HTTP status codes, the shape of the error response and the request IDs. It also covers handling errors with the client SDK's typed exceptions. A `400` caused by an invalid name in the `anthropic-beta` header is one example of an error that has a status code, a structured body and a `request_id`.